"Time horizon mismatch" is the fourth common metric mismatch in the Optimization Function Selection reference, found in the scientific-problem-selection skill of Anthropic's bio-research plugin. It describes a scientist doing long-term fundamental research whose reviewers want immediate impact. The underlying problem is a difference in value systems about when impact should materialize. The solution has two parts: articulate the project's time horizon explicitly, and provide historical examples of similar timelines.